**Q: My understanding is that if two causes have equal evidence, the root-cause-capa skill has Claude report a tie instead of picking a winner. Is that correct?**

Yes. Where two candidate root causes are supported equally, the root-cause-capa skill in the Claude for Manufacturing plugin tells Claude to present both. It warns against breaking the tie artificially to produce a cleaner-looking answer. The skill counts a stated tie as a real finding, for two reasons: it says the evidence on hand cannot separate the two candidates, and it names the test that would separate them. A quality engineer reading it learns both that the question is open and what to test next.